**Which Analytics API query parameters are specific to tenant usage keys?**

Three parameters work only with a tenant usage key, the beta Claude for Government key that reads usage and estimated cost across a tenant's organizations:

- `group_by[]=organization_id` splits the rows by organization.
- `organization_ids[]` reads only the organizations you name, up to 100. Use the `id` values from the `organizations` list in the response.
- `allow_excluded_organizations` set to `true` reads the other organizations when the request covers an excluded one, meaning an organization whose own Config settings keep it out of these keys.

Note that with `organization_ids[]`, an organization you don't name is left out without an error.